**From `tool_use` block to mouse click: routing in the computer use toolset**

Two fields decide where a computer use call goes in a Python application. `toolset_name` says which toolset the call belongs to, and `name` says which member tool of that toolset Claude wants. With `computer_toolset_20260801`, supported on models such as Claude Sonnet 5.5, the first is always `"computer"`.

Routing therefore happens in two stages. The first stage walks `response.content` and keeps the blocks that are `tool_use` blocks from the computer toolset. Calls to any other tools that the request declared, such as the bash tool, are routed separately.

```python
for block in response.content:
    if block.type == "tool_use" and block.toolset_name == "computer":
        content = handle_computer_action(block.name, block.input)
```

The second stage dispatches on the member name. Here `capture_screenshot`, `click` and `type_text` are the application's own functions:

```python
def handle_computer_action(name, tool_input):
    match name:
        case "screenshot":
            return capture_screenshot()
        case "left_click":
            return click(tool_input.get("coordinate"))
        case "type":
            return type_text(tool_input["text"])
    raise ValueError(f"Unknown or unimplemented member: {name}")
```

A name with no matching case reaches the final line and raises an error.

The keys inside `tool_input` aren't chosen by the developer. The tool is schema-less, meaning that the request supplies no input schema: the schema is part of Claude's model and can't be altered, so handlers conform to it. This explains the two styles of lookup above. For `left_click`, `coordinate` is optional, so the handler uses `.get("coordinate")`, which yields `None` when the key is missing. `click` then acts wherever the cursor already is:

```python
def click(coordinate=None):
    if coordinate is None:
        return "clicked at current cursor"
    x, y = coordinate
    return f"clicked at ({x}, {y})"
```

This version is a placeholder that only returns text describing the click.